**Checking whether a summary kept what matters**

To find out which details a summary retains, list some facts you expect to survive and some you expect to lose, give each a short answer string, and search the summary for it. Tallying the two groups separately shows the pattern of loss. The Claude Cookbook (March 20, 2026) applied this Python pattern to compaction, the Claude API's `compact_20260112` context edit (beta `compact-2026-01-12`), with `summary_text` holding the summary.

```python
probes = [
    ("Which model organism is the shortest-lived vertebrate used in aging research?", "killifish", True),
    ("In appendix Table A2, what was the effect magnitude for the IIS reduction intervention in cohort 2?", "55", False),
]
for expect in (True, False):
    group = [key for _, key, e in probes if e == expect]
    survived = sum(1 for key in group if key.lower() in summary_text.lower())
    print(expect, f"{survived}/{len(group)}")
```